# How to add a sentence to Claude Tag Bundle instructions without losing the rest

The Claude Tag API has you send instructions whole. In this beta API for Claude Enterprise organizations, a Bundle is a named set of access with optional instructions for Claude, and an update overwrites whatever text the Bundle had. You need an Enterprise Admin API key with `read:claude_tag` and `write:claude_tag`.

**1. See what a plain update does.** Suppose Support tools currently says "Check the support runbooks before you answer a customer question." This Python SDK call leaves only the new sentence:

```python
client = anthropic.Anthropic()

bundle = client.beta.organization.claude_tag.bundles.update(
    "capp_011CZkZjLP1cWxj5EtMmdgbq",
    instructions="Look for an open issue before you file one.",
)

print(bundle.instructions)
```

**2. Send old and new text together to keep both.**

```python
bundle = client.beta.organization.claude_tag.bundles.update(
    "capp_011CZkZjLP1cWxj5EtMmdgbq",
    instructions=(
        "Check the support runbooks before you answer a customer question. "
        "Look for an open issue before you file one."
    ),
)
```

The combined text has to satisfy the rules for Bundle instructions. Guard against an accidentally blank value, since `instructions=""` clears the instructions.

**3. Confirm that the sentence suits every audience.** A Bundle has a single text, used by all Slack channels and workspaces that have the Bundle attached. Each channel's or workspace's own instructions are kept apart from it and are changed through Claude Tag settings.

**4. Check the result in a fresh session.** Sessions already underway do not receive the new wording. It goes only to sessions that begin after the update, wherever the Bundle is attached.